**Questions and answers on three data traps in the Small Business plugin**

The answers come from `small-business/shared/absent-is-not-zero.md`, a file that instructs the skills of Anthropic's Small Business plugin on handling incomplete data from connected tools.

*A payload has a summary object and also the underlying rows. Which should a skill use?*
The rows. The file says "A summary object is a convenience, not a source," and tells the skill to total the rows itself, because several connectors return summaries that contradict them. One P&L summary omitted expenses altogether while USD 984,591 of expenses appeared in the rows below it.

*A label search in a mailbox returns zero messages. Is the inbox empty of leads?*
That cannot be concluded yet, as a query that failed looks exactly like one that found nothing. The skill cross-checks against what the label reports. If the label shows messages, the query is wrong and the mailbox is not. Reporting "no results" asserts something about the business and deserves as much scrutiny as any other assertion.

*A deal has no activity date. Is it new and healthy?*
No. A record without an activity date has never been touched, the worst case. Comparisons on dates skip empty fields without warning, which removes the most neglected records from the list meant to catch them. The skill ranks a missing date above the oldest date and gives it a different name.

*Where is the detail for particular connectors?*
It lives in a file for each connector. `quickbooks-report-traps.md` covers summary objects that contradict their own rows, and `gmail-inbox-traps.md` covers label queries, machine noise and credentials.